Thousands of secondhand clothing listings arrive at a resale marketplace each day, and each needs a category and size tag. The developer wired in the most capable Claude model out of habit and now wonders whether that was sensible.

Choosing the right model on the Claude Platform means weighing three things across the Claude model family: capability, speed, and cost. Among the newest models that Anthropic measured, the order from lowest to highest cost and capability is Claude Haiku 5.5, Claude Sonnet 5.5, Claude Opus 5.5, and Claude Fable 5.2, the frontier model. The top of that range can be too expensive at scale, and the bottom can fall short on quality.

Tagging is high-volume work with outputs that can be checked, so Anthropic's guidance is to try Claude Haiku 5.5 first. The developer should compare candidates on cost per completed task, not per token.